**I put a nice "When to Use This Skill" heading in the body of my SKILL.md so Claude picks it at the right moments. That helps, doesn't it?**

It doesn't, according to the skill-creator skill in Anthropic's financial-services repository. The body of SKILL.md is only loaded after the skill has triggered, so a "When to Use This Skill" section there is not helpful to Claude. Skill-creator says to put all "when to use" information in the `description` field of the YAML frontmatter, the metadata at the top of the file, and not in the body. Move those conditions into the description, which is the skill's primary triggering mechanism.